# FAQ: Enterprise Frontier Safeguards and customer-managed keys

Enterprise Frontier Safeguards (EFS) is a beta feature of Claude Platform. These questions cover how it works with customer-managed encryption keys (CMEK), which encrypt stored data under a key that belongs to the customer.

**Does EFS count as zero data retention (ZDR)?**
Yes. EFS is ZDR, and so is legacy zero data retention (Legacy ZDR). Of the two, only an EFS workspace can have a key attached.

**Why can one form of ZDR take a key when the other can't?**
A key needs stored data to encrypt. With Legacy ZDR on Claude Platform, Anthropic doesn't store your prompts or responses. An EFS workspace does write something, its Sealed Safety Data, which goes to storage that you own.

**At what point is Sealed Safety Data encrypted?**
Before it reaches your storage. With a key attached, Anthropic encrypts the Sealed Safety Data under your key and then writes it to your bucket.

**Is EFS the only kind of workspace that accepts a key?**
No. A workspace with **Standard data retention** (30 days) accepts one too. Those two are the only options on Claude Platform, and after a key is attached, data retention can't be turned off for that workspace.

**A colleague says that their company uses ZDR and CMEK together without EFS. Is that possible?**
It is on Claude Enterprise, where an organization can use CMEK and Claude Code ZDR together. The rule that CMEK and Legacy ZDR can't share a workspace applies to Claude Platform.